An integrations developer has a backlog of one-off connectors: one for the issue tracker, one for customer records, one for the database. He wants a single way to plug assistants into all of them.

Dust, an AI agent platform, adopted the Model Context Protocol (MCP), the open standard Anthropic created for connecting models to tools. Dust works on both sides of it. As an MCP client, its agents reach any compatible tool through one standard interface, creating an issue, updating a CRM record or querying a database without a custom integration built for each. As an MCP server, Dust exposes its own agents and context to other MCP-aware systems. Anthropic's case study describes this wiring as what makes Dust the orchestration layer between Claude and a company's tools.